The Chargebee plugin for Claude has a `data_lookup` group made up of two tools, and both concern metadata:

```
data_lookup-get_filter_conditions_metadata_tool
data_lookup-get_response_field_metadata_tool
```

As the names show, one gets metadata on filter conditions and the other gets metadata on response fields. They are two of the 24 tools in the plugin's Claude marketplace listing.